**Dry run: tracing the first two turns of an advisor loop by hand (Python SDK)**

Stepping through state on paper shows when a reminder to consult the advisor is sent. The advisor tool is a Messages API beta that gives an executor model access to a stronger advisor model. The loop traced here sends this request on every turn, with your own tools listed in `tools` next to the advisor:

```python
tools = [
    {"type": "advisor_20260301", "name": "advisor", "model": "claude-opus-5-6"},
    # ... your other tools
]
response = client.beta.messages.create(
    model="claude-haiku-5-5",
    max_tokens=4096,
    betas=["advisor-tool-2026-03-01"],
    tools=tools,
    messages=messages,
)
```

`NUDGE_TURN` is your own constant, left at its default of 2. It means "insert the reminder before assistant turn 2 if the advisor is still unused", a point where the executor has typically oriented itself and not yet committed to an approach.

**Turn 1.** Suppose the executor calls one of your tools and stops with `tool_use`.

1. The assistant content is appended to `messages`.
2. The loop scans for a `server_tool_use` block named `advisor` and finds none, so `advisor_called` stays `False`.
3. The `tool_use` block is yours to run. Its `tool_result` goes into a user message.
4. `turn == NUDGE_TURN - 1` holds and the advisor is unused, so `{"role": "user", "content": NUDGE_TEXT}` is appended as a second user message.

The history now ends with assistant, user (results), user (reminder). Consecutive user messages are valid and keep the reminder apart from tool output; Anthropic found them equivalent to a sibling block on Claude Haiku 4.5 and Sonnet executors.

**Turn 2.** Suppose the response holds a `server_tool_use` block named `advisor`. The flag becomes `True`. The loop writes no `tool_result` for that block, because results are returned only for `tool_use` blocks.